**Q: When my Claude Managed Agents agent kicks off a workflow, I assume it's blocked until that finishes, and it's one run per session at a time?**

Both assumptions are off. In Claude Managed Agents (beta), a workflow is a program that the agent writes to run many agents, and the server executes it in the background. While a run is going, the agent that your session runs is free to continue with other work or to end its turn, and it can also check on the run.

A session isn't restricted to a single run either: several workflow runs can be open in it at once. To watch them from your application, read the session's event stream, which is where you follow runs.